**Q: We're holding the EFS bucket for a customer ourselves. Does it matter which of our AWS accounts it lives in?**

It does. A platform that offers Enterprise Frontier Safeguards (EFS) on Amazon Bedrock and holds an end customer's S3 bucket should create it in the AWS account that makes the requests to Claude. If the bucket sits in any other account, your transcripts can leave out your system prompt and tool definitions.

Suppose one account sends your customers' traffic and a second one holds internal archives. The EFS bucket belongs in the first. This account setting is for the case where your platform holds the bucket. When the end customer holds it, the transcripts they receive leave out your system prompt and tool definitions.